Jupyter notebook editing with the Claude Code VS Code extension involves one step before the edit and one after. Save the notebook before you ask Claude for an edit, so that Claude works from your latest cells. After Claude replaces a code cell, rerun that cell to restore its output.